A business reporter who recently moved to the United States is editing a piece on AI in personal finance. The draft mentions Intuit, and she asks a colleague what the company is best known for and who uses that product.

The answer is TurboTax. It is Intuit's flagship product, and it helps millions of Americans accurately prepare and file their taxes each year. Intuit itself is a global financial technology platform for consumers and small businesses.

TurboTax is also the reason Intuit belongs in her article. Anthropic's case study on Intuit describes how the company integrated Claude into its AI financial assistant, Intuit Assist for TurboTax, to generate clear and accurate tax explanations for TurboTax customers.